**Newcomer here. In a multiagent setup, what goes on the agent and what goes on the session when MCP is involved?**

Claude Managed Agents (beta) splits it in two. MCP servers and tools are agent-scoped, meaning every agent definition declares its own. Credentials are session-scoped: they are held in vaults, and the `vault_ids` you pass at session creation apply to every thread. A thread is the isolated event stream in which one agent runs.

To prepare the credentials, go through all the agents that the session can use and note each MCP server they declare. The session needs a vault credential for every server on that list, including a server that only one subagent calls. In Python:

```python
session = client.beta.sessions.create(
    agent=lead_agent.id,
    environment_id=environment.id,
    vault_ids=[vault.id],
)
```